Residents report neighborhood problems through a town's mobile app, and each report must be routed as pothole, streetlight, graffiti or noise. The old code ended every request with an assistant message saying "Category:" so that Claude would add one word. Claude 4.6 and later models, and Claude Mythos Preview, answer that last-turn prefill (a partial reply for Claude to continue) with a 400 error.

Classification has two replacements on these models. One uses tool calling: the developer defines a tool with an enum field, a field limited to a fixed list of values, and fills it with the four valid labels. Claude then gives its classification through that field. The other uses structured outputs, the feature built to make Claude's responses follow a given schema.

Either way, the "Category:" fragment is deleted and the request ends with the resident's report in the `user` message.